Some shopping requests only make sense as several purchases with a structure linking them: equipping a trip, preparing an event, supplying a project. Others ask to revise a plan the agent showed earlier. In Anthropic's anthropics/commerce-agents repository, the customer-facing shopping agent handles both cases with the skill named `planning-goals`, whose file is `shopping-agent/skills/planning-goals/SKILL.md`. Its description draws a boundary as well, saying it is "Not needed for a single item, however carefully chosen."